Wedding planners want a seating chart they can attach to an email. The app's developer already has Claude build the chart and has an identifier for the finished file, but his workaround is asking Claude to print the contents as text so he can rebuild it locally.

The Files API retrieves it directly. Files that Claude saves to its output directory while using the code execution tool, the Claude API's sandboxed container for Bash and file work, are returned as file IDs in the tool result. Given one of those IDs, the Python SDK needs three calls:

```python
from anthropic import Anthropic

client = Anthropic()

def save_generated_file(file_id: str) -> None:
    file_metadata = client.files.retrieve_metadata(file_id)
    file_content = client.files.download(file_id)
    file_content.write_to_file(file_metadata.filename)
    print(f"Downloaded: {file_metadata.filename}")
```

`retrieve_metadata` supplies the filename, `download` fetches the content, and `write_to_file` saves it under that name. When a response yields several IDs, call the function once for each.